A lawyer at a hardware startup has two items on her desk. A sensor product is nearing launch and she worries that someone else's patent could block it, and an engineer has written up an idea and wants to know whether it is worth protecting. The `ip-legal` plugin from Anthropic's claude-for-legal repository treats these as two jobs.

The fto-triage skill addresses the first. FTO means freedom to operate, and the skill flags references that an attorney should read before launch. The invention-intake skill addresses the second with a first-pass patentability screen of the invention disclosure, covering novelty, obviousness, §101, bar dates, detectability and strategic value.

```
/ip-legal:fto-triage [product / claim scope]
/ip-legal:invention-intake [disclosure]
```

Neither skill drafts patent claims, which the plugin leaves to a patent agent or patent attorney.